`ListComplianceActivities` and the Safety Cases actions both authorize routes under `/v1/compliance` on Claude Platform on AWS, yet managed IAM policies treat them differently. The first, which reads the Compliance API's organization-wide audit log, comes with any managed policy containing the `List*` wildcard. The Safety Cases actions, used to review messages flagged by automated safety monitoring, appear in `AnthropicFullAccess` and in no other managed policy. They are also untouched by `Get*` and `List*`, whether the wildcard sits in an `Allow` statement or a `Deny` statement.